**Q: In Claude Cowork, what's the difference between a skill and a plugin? I keep seeing both words.**

Scope is the difference. A skill in Claude Cowork is a single playbook for one kind of task. A plugin is a package built around a whole job: it holds several skills together with the connectors and subagents those skills rely on. (A subagent is a purpose-built helper that a skill can start to handle one part of the work in its own context.) If drafting a board memo is one skill, a monthly-close plugin could contain that skill alongside skills for pulling the actuals and building the variance table, plus whatever connectors and subagents they depend on.